Lena edits lecture videos for a university department. For most lectures she wants the slides with the professor beside them, but for panel discussions she wants all the faces. She asks a colleague how a script could tell the recorded versions of a Zoom meeting apart.

The Zoom plugin's REST API recordings reference, in Anthropic's knowledge-work-plugins GitHub repository, says a recordings response includes multiple file types. Four of them describe a view. `shared_screen_with_speaker_view` is the screen share plus the speaker, and `shared_screen_with_gallery_view` is the screen share plus the gallery. `active_speaker` holds the speaker view only, while `gallery_view` holds the gallery view only.

For lectures, the script picks `shared_screen_with_speaker_view`. For panels it picks `gallery_view`, or `shared_screen_with_gallery_view` when Lena wants the shared screen included.